Ines builds a wall display for a control room and wants the graphics card, not the processor, to handle colour conversion of incoming Zoom video on her Linux machine. The Zoom plugin's Linux Video SDK guide, in Anthropic's knowledge-work-plugins repository, shows a class for this, `OpenGLVideoRenderer`, which implements `IZoomVideoSDKRawDataPipeDelegate`.

Each frame arrives in YUV420 as three planes: Y for brightness at full size, and U and V for colour. In `onRawDataFrameReceived`, each plane becomes its own `GL_LUMINANCE` texture through `glTexImage2D`. Y uses the full width and height, while U and V use `width/2` and `height/2`:

```cpp
glBindTexture(GL_TEXTURE_2D, yTexture_);
glTexImage2D(GL_TEXTURE_2D, 0, GL_LUMINANCE, 
            width, height, 0, GL_LUMINANCE, GL_UNSIGNED_BYTE, 
            data->GetYBuffer());

glBindTexture(GL_TEXTURE_2D, uTexture_);
glTexImage2D(GL_TEXTURE_2D, 0, GL_LUMINANCE, 
            width/2, height/2, 0, GL_LUMINANCE, GL_UNSIGNED_BYTE, 
            data->GetUBuffer());

glBindTexture(GL_TEXTURE_2D, vTexture_);
glTexImage2D(GL_TEXTURE_2D, 0, GL_LUMINANCE, 
            width/2, height/2, 0, GL_LUMINANCE, GL_UNSIGNED_BYTE, 
            data->GetVBuffer());

// Use shader to convert YUV to RGB on GPU
RenderWithYUVShader();
```

The final call runs a shader that converts YUV to RGB on the GPU.